Claude data is not deleted simply because a Slack Enterprise Grid admin took away the org-wide installation of the Claude app, either across the entire grid or for a single workspace. Deletion needs a step on the Claude side, performed by an Owner of the Claude organization. That step is disconnecting the Grid, which is done in the organization's Claude Tag settings.